**I handle `.contextSizeExceeded` to catch prompts that are too long for Claude. That covers it, surely?**

It misses the usual case. The Claude for Foundation Models Swift package (beta) surfaces `LanguageModelError.contextSizeExceeded` in two situations: a request over the API's size limit (HTTP 413), or an invalid request whose error message contains the word `context`.

The usual error for a prompt that's too long reaches your app differently, as an API error type that the package doesn't make public. Catch it with a general `catch` and read `localizedDescription`:

```swift
do {
  let response = try await session.respond(to: prompt)
  print(response.content)
} catch let error as LanguageModelError {
  // Includes `.contextSizeExceeded`.
} catch {
  print(error.localizedDescription)
}
```